Leaving a latency change untested on a Claude API workload is the one decision an eval cannot undo, so a cached availability table is never sufficient grounds for calling a change "not available"; its documentation page has to be fetched and has to confirm that. Every exclusion is written on a line of its own with a reason. Changes suited to the workload's shape, changes the user asked for and newer ones are all included. These are the lever rules of the measured latency search plan.